**Who updates what, and when the settings file goes away**

An iteration counter that changes as the loop runs, a state file removed on loop exit, and a Stop hook devoted to loop control are the traits of the ralph-loop Claude Code plugin. A different set of traits, with updates to the PR number and status, deletion done manually or on completion, and a Stop hook that sends notifications, belongs to multi-agent-swarm. The plugin-dev plugin-settings reference draws this contrast between the two plugins, each of which keeps its state in a `.claude/plugin-name.local.md` file.